Five jobs come up when managing stored files on the Claude Files API from Python, and each maps to a method. Storing a file is `upload`, seeing what is stored is `list`, checking one file's details is `retrieve_metadata`, removing it is `delete`, and fetching its content is `download`, which accepts only files that skills or the code execution tool created. Checking, removing and fetching each need the file ID string, for example `"file_011CNha8iCJcU1wXNR6q4V8w"`. All five live on `client.files` in SDK 0.124.0 or later, with no beta header. Amazon Bedrock and Google Vertex AI don't provide the Files API.